Script source code in an Agent Skill on Claude Platform stays out of Claude's context window at all times when the script is run. A Skill is a directory of instructions and files, and it may include executable scripts such as `validate_form.py`. Claude runs such a script through bash and receives only what it outputs. For `validate_form.py`, that might be the text "Validation passed" or a specific error message. The lines of code that produced the result are never loaded.